**How can I compare the time a scheduled agent was supposed to fire with the time the attempt was recorded?**

Both timestamps are on the deployment run, the record that a Claude Managed Agents scheduled deployment (beta) produces for every trigger attempt. Here is an excerpt:

```json
{
  "type": "deployment_run",
  "id": "drun_01abc124",
  "deployment_id": "depl_01xyz",
  "trigger_context": { "type": "schedule", "scheduled_at": "2026-05-09T00:00:00Z" },
  "agent": { "type": "agent", "id": "agent_01ghi789", "version": 3 },
  "created_at": "2026-05-09T00:00:01Z"
}
```

`trigger_context` describes what triggered the run: in this case the schedule, with the slot given in `scheduled_at`. `created_at` is the record's creation time, one second later in this example. The same record identifies its parent deployment through `deployment_id`, and its `agent` object gives the ID and version of the agent involved.